Turning ordinary Claude Messages API calls into one asynchronous job means wrapping each call's parameters in a `params` object, labeling it with a unique `custom_id`, and passing the whole list as `requests` to the Message Batches API. In the Python SDK:

```python
import anthropic
from anthropic.types.message_create_params import MessageCreateParamsNonStreaming
from anthropic.types.messages.batch_create_params import Request

client = anthropic.Anthropic()

message_batch = client.messages.batches.create(
    requests=[
        Request(
            custom_id="my-second-request",
            params=MessageCreateParamsNonStreaming(
                model="claude-opus-5-6",
                max_tokens=1024,
                messages=[{"role": "user", "content": "Hi again, friend"}],
            ),
        ),
    ]
)
```

The result is a new Message Batch holding that one request.